**Connectivity and expertise: how MCP and skills divide the work**

Imagine entering a hardware store to fix a broken cabinet. Wood glue, clamps and replacement hinges are all on the shelves, yet knowing what to buy and how to use it is a separate problem. Anthropic uses this scene in its December 2025 article on Claude's skills and Model Context Protocol (MCP) servers. MCP resembles access to the aisles. A skill resembles the helpful employee who walks the customer through the repair, points out the right supplies and demonstrates proper technique. Lacking the context a skill supplies, Anthropic says, Claude has to guess what the user wants; given a skill, it can follow the user's playbook.

In technical terms, MCP is responsible for connectivity: secure, standardized access to external systems, whether GitHub, Salesforce, Notion or a company's internal APIs. Skills are responsible for expertise, meaning domain knowledge and workflow logic. A skill knows when to query a CRM, what to look for in the results, how to format the output and which edge cases call for different handling.

Keeping the two apart makes the architecture composable. One skill can orchestrate multiple MCP servers, and one MCP server can support dozens of different skills. When a team adds a connection, its existing skills can incorporate it, and when it refines a skill, the skill works across all connected tools.

The boundary has some overlap. An MCP server may carry instructions of its own, in the form of tool usage hints and prompts for common tasks, and this keeps tool-specific knowledge near the tool. Anthropic advises keeping such instructions generic by design.